**Is there a menu for picking a Claude Code output style?**

*I never remember the style names, so I'd like to choose from a list. I bounce between the terminal and VS Code all day.*

Both places have a menu for output styles, the instruction sets that shape Claude's role, tone, and response format. In the terminal, run `/config` and select **Output style**. In the VS Code extension, type `/` to open the command menu and select **Output styles**, with an "s" on the end. The VS Code list includes your custom styles, and it requires Claude Code v2.1.257 or later. Either menu saves your pick to `.claude/settings.local.json`.